**Q: Does the Tella connector only let Claude work on a single video, or does it cover everything I have in Tella?**

It covers everything. The Tella connector, listed in the Claude marketplace, brings your entire Tella video library into Claude. Tella is a tool for recording and sharing videos such as screen recordings, demos, tutorials and talking-head videos.

With the connector added, you edit and manage those videos in plain language. The listing's one-line summary is "Edit, polish, and publish your Tella videos by chatting with Claude." That spans cutting footage, adding finishing touches such as zooms and music, organizing playlists and tags, and exporting finished videos.